**Finding model request boundaries among Amazon Bedrock session events**

The start and end of a model request have their own event types in a Managed Agents session on Amazon Bedrock (beta): `span.model_request_start` and `span.model_request_end`. This request lists only those two:

```
GET /anthropic/v1/sessions/{session_id}/events?types[]=span.model_request_start&types[]=span.model_request_end
```

Outcome evaluation accounts for the other three span types the endpoint lists, `span.outcome_evaluation_start`, `span.outcome_evaluation_ongoing` and `span.outcome_evaluation_end`, although outcomes themselves are unsupported on Amazon Bedrock.